`from anthropic import AnthropicFoundry` brings in the Microsoft Foundry client of the Anthropic Python SDK, and every other platform client is imported the same way. All six classes live in the base `anthropic` package. A pip extra such as `anthropic[vertex]` installs the additional dependencies that a given client needs. `AnthropicFoundry` needs none, while the other five each have an extra. `AnthropicAWS` and `AnthropicGoogleCloud` are in beta.

```python
from anthropic import AnthropicFoundry
from anthropic import AnthropicVertex
from anthropic import AnthropicGoogleCloud
from anthropic import AnthropicAWS
from anthropic import AnthropicBedrockMantle
from anthropic import AnthropicBedrock
```